The owner of a ski-rental shop wants an AI worker that drafts the morning snow-and-gear bulletin. His nephew, who writes the shop's Ruby code, expects one call that takes a prompt and starts working.

Claude Managed Agents, reached through `client.beta` in the Ruby SDK, splits this up. A session is one run of work, and it draws on two resources that were made earlier. The agent, from `client.beta.agents.create`, holds `model`, `system_` and `tools`. The environment comes from `client.beta.environments.create`. Creating the agent is the required first step, since a session needs an agent that already exists.

With the objects returned by those two calls held in `agent` and `environment`, the session names each:

```ruby
session = client.beta.sessions.create(
  agent: {type: "agent", id: agent.id, version: agent.version},
  environment_id: environment.id,
  async_tools: {type: "enabled"},
  title: "Morning bulletin"
)
```